**`claude_code_metrics` and `cowork_metrics` in plugin usage rows**

`claude_code_metrics` and `cowork_metrics` are objects on every row that the Claude API's beta Get Plugin Usage endpoint (`GET /v1/organizations/analytics/plugins`) returns. Each holds `distinct_session_plugin_used_count`. In the first object it counts distinct Claude Code sessions in which the plugin was invoked, and in the second it counts distinct Cowork sessions. The value is null on aggregated rows where a distinct count cannot be computed.

```json
"claude_code_metrics": {
  "distinct_session_plugin_used_count": 0
},
"cowork_metrics": {
  "distinct_session_plugin_used_count": 0
}
```